# Worked Example: One Terminal Session in Claude Code 2.1.354

This example follows a developer on a Team plan through a session in Claude Code, Anthropic's agentic coding tool, using features that version 2.1.354 added or improved.

At start-up a warning appears, because auto memory's `MEMORY.md` has passed its 200-line or 25KB load limit. The same condition shows as a line in `/status`. She runs `/doctor prompt-audit`, which since 2.1.354 checks saved memories and looks for writing-style rules, such as "sacrifice grammar", that make Claude's writing worse.

Next she resumes a conversation that is still open in the desktop app. Claude Code shows a notice, since the two can't see each other's work; a second terminal would trigger it as well.

She sets effort with Shift+Up/Down. In Apple Terminal she would press Ctrl+X then = or -. The shortcut is limited to the newest models on clouds, and it is unavailable on the Claude apps gateway or the Claude API with telemetry off.

Her `/goal` text is longer than the old 4,000-character cap but within the new 8,000, and it ends with "or stop after 20 turns". Claude stops sooner once the goal is met, and if only that limit ended the goal, it says so.

Finally she sends a local file to a connector that supports it. Her owner has turned on File transfers, as Team and Enterprise require, and Claude asks before this first file to that connector. A file the connector offers is saved in `connector-downloads` under `~/.claude/projects`. Both transfers also work in VS Code and the desktop app, but neither works with `-p`.